**Q: `max_items` left unset on `anthropic_beta_memories` means no cap, right?**

Right. In the Anthropic Terraform provider, `max_items` is an optional number on the `anthropic_beta_memories` data source that sets the maximum number of items to fetch from the memory store. When it is unset, all items are fetched. Setting it to 0 has the same effect, so 0 does not mean "fetch nothing." To limit the results, give it the number you want:

```hcl
data "anthropic_beta_memories" "some" {
  memory_store_id = "memstore_..."
  max_items       = 10
}
```